A developer sends a message to a Claude Managed Agents session and gets a 400 error back, in a workspace where Anthropic's reviewers no longer examine automated safety findings. If that workspace can't run sessions, this is the usual symptom, and creating a session normally fails the same way. Some workspaces behave differently, accepting the request and letting the session fail only at run time. The remedy is a workspace that has Anthropic Human Review on. When the 400 error is returned, its code is `workspace_human_review_disabled`.